**Q: Which model does the claude-quickstarts webhook-demo agent run on, and what name does it go by?**

It uses `claude-opus-5-5`. The webhook-demo agent, shared by the webhook-started self-hosted sandbox providers in anthropics/claude-quickstarts, sets its identity in the frontmatter of `webhook-demo.md`:

```yaml
name: Self-hosted sandbox demo (webhook providers)
description: A general assistant whose tools run in a sandbox you host on a cloud provider
model: claude-opus-5-5
```

So the agent's name is "Self-hosted sandbox demo (webhook providers)", and its description reads "A general assistant whose tools run in a sandbox you host on a cloud provider". Running `ant apply` sends these fields as part of the agent's configuration.